Scores that reward copying the old model are misleading for a team deciding whether to move its Claude application to a new one. They arise when the expected answers were generated by the incumbent, or by any other model being compared, and each output is graded on how well it matches them. The remedies are to grade with a rubric or a pairwise judge, or to get a sample of the expected answers human-verified beforehand. `/claude-api build-eval` raises this warning for reference-match scoring against model-derived gold.